`tags.claude_apps[<key>]` is the grouping that a request needs in order to show chat and session tag values in Claude Platform's Usage and Cost Analytics API (beta, header `analytics-usage-cost-2026-08-24`). When every row has a `null` value, confirm that the request groups by it. Then confirm that the code reads the value from `claude_apps` and uses the tag key as it's stored, which is the spelling that rows show. Also check that the tag is allowed on chats and sessions.